**Triage log: five requests to a Claude Console administrator**

An administrator who handles Claude reporting received five requests in one week and routed each to a tool. The Claude Code Analytics API, part of the Admin API, returns daily aggregated usage metrics for Claude Code on the Claude API.

1. *Finance wants Claude Code spending split by project.* This goes to the Claude Code Analytics API. Watching spending patterns and allocating costs to teams or projects is one of its common uses, and each record carries an estimated cost per model in US cents.
2. *The CFO wants token usage and cost for the whole organization.* The Usage and Cost Analytics API covers that wider scope. The Claude Code Analytics API concentrates on a team's development workflow in Claude Code.
3. *An internal reviewer wants audit and activity data.* The Compliance API retrieves it.
4. *The on-call team wants an alert while usage is happening.* The Claude Code Analytics API has no real-time data, so the administrator suggested the OpenTelemetry integration, which suits live monitoring, custom metrics and alerting.
5. *A manager wants figures for two contractors who sign in with Max subscriptions.* The Claude Code Analytics API does not return subscription-plan usage. Three alternatives exist: the Claude Enterprise Analytics API requires a Claude Enterprise organization, the Analytics dashboard in claude.ai requires a Team or Enterprise plan, and OpenTelemetry export has no plan restriction. Only OpenTelemetry export fits Max.

Finance also asked whether pulling its report every morning would add to the bill. It would not, because calls to the Claude Code Analytics API carry no charge.